# Worked example: tracing a `global` prefix through Claude Code on Amazon Bedrock

A team runs Claude Code on the Amazon Bedrock Invoke API in a `us-*` region. The account has `global.` inference profiles enabled, and Claude Code is able to list the account's profiles. Left alone, it would prefer the geography-specific `us.` prefix, so a developer on Zsh runs:

```bash
export ANTHROPIC_BEDROCK_REGION_PREFIX=global
```

A colleague on PowerShell runs `$env:ANTHROPIC_BEDROCK_REGION_PREFIX = "global"`.

Claude Code now resolves each model by what the account lists:

- **A `global.` profile exists.** Claude Code uses it. The primary model becomes `global.anthropic.claude-opus-5-6` where it was `us.anthropic.claude-opus-5-6`.
- **Only a profile under another prefix exists.** Claude Code takes any matching profile, so this model doesn't go through `global.`.
- **No matching profile exists.** Claude Code uses the built-in model ID with `global.` and doesn't verify availability at this step. For the session's default models, the startup model checks still test whether the account can use them.

The change also matters for an allowlist. Suppose managed settings, on Claude Code v2.1.287 or later, contain:

```json
{
  "availableModels": ["us.anthropic.claude-opus-4-8", "us.anthropic.claude-sonnet-4-5-20250929-v1:0"],
  "enforceAvailableModels": true
}
```

This list was written to permit Opus 4.8 and Sonnet 4.5 for a deployment that resolves to `us.` profiles. The startup checks match every entry against the inference profile ID they would send, and the region prefix is part of that comparison. Once the team's models resolve to `global.` profiles, the administrator should write the entries in those IDs.